The `[verify]` tag, in the policy-redraft skill of Anthropic's claude-for-legal regulatory-legal plugin, marks any effective date, threshold, citation or requirement that came from model knowledge or an unverified source. The skill requires the tag inline in the redrafted policy text, not just in the memo's change summary. It also carries source tags through from the `policy-diff` output without stripping them. Those tags are `[Federal Register]`, `[web search — verify]`, `[model knowledge — verify]` and `[user provided]`.